**Do repository and branch names end up in Anthropic's records?**

Repository and branch names are included in the records Anthropic can keep for pull requests made through Anthropic-managed git; for fetches and pushes, a hash of the repository name may be included. An organization's data retention period doesn't govern any of those three record types. Records with identifiers can also exist for failed credential sign-ins and for the tokens Anthropic issues for model calls. These belong to the records kept for a self-hosted Agent Proxy, covering Claude Tag sessions and claude.ai/code sessions.